A systems administrator finds a toggle deep in a collaboration tool's settings that turns off model training, flips it, and tells legal the matter is handled. The saas-msa-review skill in Anthropic's claude-for-legal commercial-legal plugin would not stop there. Its step on opt-out scope and durability notes that many vendors default to training and offer an opt-out buried in an admin console.

The skill has Claude ask three questions about any such opt-out. Does it cover all AI uses or only some? Does it survive renewals and TOS (terms of service) updates? Is it per-user or per-org? Claude is also told to check whether the contract itself makes the default explicit. The answers are matched to the team's position in the practice profile's `## AI/ML training rights` section.